**Q: Once my terminal is signed in to our organization and Claude Code uses the Enterprise Admin Console connection, where do my prompts actually go? Does anything still talk to Anthropic?**

The connection is the provider or gateway on the console's **Connection** page for your Claude Desktop third-party (3P) organization. While your terminal uses it, model requests and their content travel from the terminal to that provider or gateway, or to the provider's base URL if your administrator set one. If an OpenTelemetry collector is configured, the terminal also sends it telemetry, including the content that the administrator selected.

Claude Code does still contact Anthropic. It does so for the sign-in, for the console settings, and for a few other things, such as its own telemetry.